**Rotation and addition compared: two ways transparency log keys change**

Anthropic signs the checkpoints of the Access Transparency transparency log, a beta feature read through the Compliance API. A checkpoint is a signed statement that commits to all entries so far. The signing keys are listed in the `log_keys` array from `GET /v1/compliance/transparency_log/keys`, and that list can change in two ways.

| | Planned rotation | Added key |
| --- | --- | --- |
| Effect on the current key | The new key takes its place | The new key stands beside it |
| When `log_keys` lists the new key | Before it signs anything | After it starts signing |

A rotation is a cutover. From one checkpoint onward, the new key signs and the replaced key no longer signs new checkpoints. In a planned rotation earlier keys remain in the list, which is why a checkpoint saved before the cutover still verifies afterward.

The order of the array carries meaning throughout. ECDSA keys come first and keys of other algorithms follow. Within each algorithm, the first entry is the key that signs new checkpoints, and the remaining entries run from newest to oldest. The array is never empty. Suppose ECDSA key B has replaced ECDSA key A, and an `ml_dsa_65` key C is signing as well. The list then reads B, A, C.

How a verifier learns of either change depends on its design. One that fetches the key set on every run picks up new entries as they are listed. One that holds the set locally watches the `key_hash`, the 4-byte selector at the start of each decoded signature value, and re-reads the endpoint on meeting a value it does not hold.